**Claude Cowork for transaction reconciliation**

Claude Cowork, a workspace in Claude, can reconcile transactions across a person's accounts. The inputs are bank exports and ledger files. Cowork matches the transactions in one source against those in the others, flags the discrepancies it finds, and produces an annotated reconciliation report as its output. A typical request supplies a checking account statement export and a chart of accounts for one month and asks Claude to flag anything that doesn't line up.